**`disableDesktopLocalSessions` set in two places**

`disableDesktopLocalSessions` exists both as a key in Claude Desktop's configuration and as a key in Claude Code's managed settings. It controls Code sessions that run on the user's device. When an administrator has set it in both locations, a value of `true` in just one of them is enough: local Code sessions in Claude Desktop are turned off.